**Q:** I'm estimating costs for a Claude Managed Agents setup: the agent is `claude-sonnet-5-6`, and its advisor is `claude-opus-5-6`. I figured everything in the session is charged at the agent's Sonnet rates, since it's one agent. Is that how it works?

**A:** Not for consultations. In Managed Agents (beta), each time the primary thread consults its advisor, that consultation is billed at the advisor model's rates. In your setup, those tokens are priced as Claude Opus 5.6 tokens.

You can see them in two places. Every consultation runs as its own thread, so its tokens appear in that advisor thread's usage. They also appear in the session's totals, which means you shouldn't add the advisor thread's usage on top of the session figure.